Adaptive thinking is the Claude API mode in which the model decides dynamically when to think and how much thinking to do. It is the recommended mode for Claude 4.6+ models. That group includes Fable 5, 5.1 and 5.2, Mythos 5, 5.1 and 5.2, Opus 4.6 and later, and Sonnet 4.6 and later. In the Anthropic C# SDK, the class `ThinkingConfigAdaptive` selects it.